**Different rules for search and fetch on the same agent?**

*My research agent in Claude Managed Agents should read pages but never run searches, and there's a scraper site I want it to avoid. Some sessions use our self-hosted environment. I assumed this needs environment networking settings.*

Set it in the agent toolset instead. In Claude Managed Agents (beta), the toolset gives per-tool control over `web_search` and `web_fetch` in both environment types, self-hosted included. Each tool can be turned off with `enabled: false` or restricted with `allowed_domains` / `blocked_domains`.

For your agent, set `enabled: false` on `web_search` and list the scraper site under `blocked_domains` on `web_fetch`. Environment settings could not cover the self-hosted sessions, because `networking` does not apply to self-hosted environments and they do not limit these tools.